**Test plan for the event loop of a Claude Managed Agents client**

These five cases exercise a TypeScript client that reads a session's event stream, answers approval requests with `user.tool_confirmation`, and stops sessions with `user.interrupt`.

**Case 1: interrupt during a model request.** Follow the order of the reference example `interrupt.ts`. Wait for `span.model_request_start`, send `user.interrupt` at that moment, consume the stream until the session is idle, and confirm the result by calling `sessions.retrieve()`.

**Case 2: exit conditions after an interrupt.** Feed the drain loop each event below and compare its behavior.

| Event | Expected behavior |
|---|---|
| `session.status_terminated` | Loop exits |
| `session.status_idle`, `stop_reason.type` is not `'requires_action'` | Loop exits |
| `session.status_idle`, `stop_reason.type` is `'requires_action'` | Loop keeps reading |

**Case 3: an approval request from an `auto` tool.** Supply an `agent.mcp_tool_use` event with `evaluated_permission === 'ask'` for a tool whose `permission_policy` is `{ type: 'auto' }`. The client must answer it exactly as it answers an `always_ask` tool. A failure here shows that the code checks the configured policy when it should check the event's `evaluated_permission`, the field that covers both `always_ask` calls and `auto` calls the server left undetermined.

**Case 4: several requests at once.** Supply two tool-use events that are both marked `'ask'`. Expect two confirmations, one for each event.

**Case 5: unfamiliar audit values.** The client logs `event.evaluation`, with its `type` and `reason_code`, for audit. Supply an evaluation whose `type` or `reason_code` the client has no branch for. The expected result is a log entry that preserves the value and a loop that keeps working.